**Why a retired model is missing from Claude Code's model list**

A retired model no longer appears among the models Claude Code shows unless it happens to be the one in use at that moment. Someone who looks for such a model and cannot find it is seeing a change from December 3, 2026, when Claude Code 2.1.336 altered the `/model` command to omit retired models.